**Could someone share a Python script that deliberately triggers a thinking prefix mismatch on Claude?**

This one uses the Anthropic Python SDK's beta Messages method with `claude-opus-5-6`. It adds a system prompt on the final turn only, which alters the content ahead of the earlier thinking blocks. `"drop_block"` makes the API drop invalid blocks and report them in `input_transformations`.

```python
import anthropic

client = anthropic.Anthropic()

user_turns = [
    "How many positive integers below 500 have exactly 6 positive divisors?",
    "How many have exactly 8?",
    "How many have exactly 10?",
]

messages = []
for turn, user_turn in enumerate(user_turns, start=1):
    messages.append({"role": "user", "content": user_turn})
    response = client.beta.messages.create(
        model="claude-opus-5-6",
        max_tokens=16000,
        thinking={
            "type": "adaptive",
            "block_binding": {"prefix_mismatch_behavior": "drop_block"},
        },
        system="Answer briefly." if turn == len(user_turns) else anthropic.omit,
        messages=messages,
        betas=["thinking-binding-controls-2026-08-01"],
    )
    messages.append({"role": "assistant", "content": response.content})
    for entry in response.input_transformations or []:
        if entry.type == "thinking_dropped":
            print(entry.type, entry.path, entry.reason)
```

`anthropic.omit` leaves `system` out of the earlier requests, and appending `response.content` whole keeps the thinking blocks in the history.